**Q: Our Zoom SDK logs from different devices show 8, 100000400 and a couple of named constants. Which platform does each belong to, and what do they mean?**

The error code reference in the Zoom plugin for Claude (Anthropic's knowledge-work-plugins repository) lists four platform-specific entries:

| Code | Meaning | Platform |
|---|---|---|
| 8 | SDK not authorized | Windows |
| 100000400 | Meeting join failed | Windows |
| `MobileRTCMeetError_Success` | Success | iOS |
| `MEETING_STATUS_INMEETING` | In meeting | Android |

The two numeric codes are Windows problems: 8 means the SDK is not authorized, and 100000400 means the meeting join failed. The named constants do not signal failure. On iOS, `MobileRTCMeetError_Success` means success even though "Error" appears in its name, and on Android, `MEETING_STATUS_INMEETING` means in meeting.